On paper, the redesign of a city-permits assistant looked like a clear win: a trimmed prompt, tool definitions deferred with tool search, instructions moved into skills, and zoning rules served a page at a time by a tool. The opening request to the Claude API shrank sharply. Before shipping all four changes, the developer should compare each one end to end.

Input-token levers can move work as well as remove it. Each can add a call or add tokens elsewhere, and the model may spend turns fetching what it previously read inline. If most permit questions need several zoning pages, fetching them may cost turns that the inline version never needed.

A smaller first request is therefore not proof of a shorter wait. The eval decides which of the four to keep, and the answer may be only some of them.